A support-tooling developer rewrote the standing instructions for her Python agent, resumed yesterday's session, and saw no change at all. Her edit was saved correctly, so the cause lies in a default of the Claude Agent SDK for Python.

Claude Code builds the system prompt on a session's first request, records it, and reuses it on every later request, including after the session is resumed. A changed custom prompt, or changed `append` text on the `claude_code` preset, therefore has no effect until the session is compacted or a new session is started. Starting a new session picks up her new wording.

Alternatively, with Claude Code CLI 2.1.257 or later, setting `snapshot` to `False` in the system prompt dict rebuilds the prompt on every request. Before CLI 2.1.265, a session with an `append` or custom prompt recorded it only when `snapshot` was True.